A newsroom's developer is adding a one-click "yes" button for editors whose reporters want a larger Claude budget. She searches the request data for the figure the reporter asked for and can't find one.

No such figure exists. In the Spend Limits API, a spend limit increase request, created when a member clicks **Request more usage** in claude.ai, carries no requested amount. The admin chooses the new limit and sends it as `amount` to `POST /v1/organizations/spend_limit_increase_requests/{id}/approve`. That call writes a per-user spend limit for the requester and moves the pending request to `approved`.

The button therefore needs an input field or a policy that picks the number, expressed as a string in minor currency units (`"75000"` is $750.00 USD). Approval requires an Enterprise Admin API key with the `write:spend_limits` scope, and the API is for Claude Enterprise organizations only.